A team making a 3D-printing quote tool runs hundreds of trial jobs through an agent that inspects model files on the team's own workstation. After each batch, a script wipes the working folder. The developer assumes that this cleanup also clears the conversation records from those trials.

Those records need a separate step. In Claude Managed Agents (beta, header `managed-agents-2026-04-01`, on the Claude API and Claude Platform on AWS), sessions are stateful resources, and their transcripts persist until you delete them. The self-hosted worker, which claims sessions and runs tool calls, uses a working directory such as `/workspace` on the team's host. Emptying that directory deals with local files. The sessions are API resources under `/v1/sessions`. To be rid of the trial transcripts, the developer has to delete them explicitly as part of the batch cleanup, and until then they remain.